Consistently thorough results that outperformed the other tools his company had tested: that was Dennis Xu's assessment of Anthropic's web search in the announcement of May 7, 2025. He added that "the depth and accuracy of Claude's responses and its ability to function as a research agent will make a significant difference in how effectively we enable our customers to build web-enabled products." Xu spoke as co-founder of Adaptive (Adaptive.ai), an AI tool that consumers use to create end-to-end apps.